**Briefing: The Commit Commands Plugin**

**What it is.** Commit Commands is a plugin in the Claude marketplace on claude.com. Its listing describes it this way: "Streamline your git workflow with simple commands for committing, pushing, and creating pull requests". The plugin automates common git operations, and the commit messages it generates with AI match the style conventions already present in the repository.

**Adoption.** The install count shown on the plugin's marketplace listing was 171,244.

**What it adds.** The plugin supplies three slash commands, which are instructions typed with a leading slash:

```
/commit
/commit-push-pr
/clean_gone
```

The first makes a commit. The second combines a commit, a push to a feature branch and a new pull request, which is a proposal to merge a branch's changes. The third removes local branches that have been deleted from the remote repository.

**What it needs.** Three requirements are stated for Commit Commands:

- Git has to be installed and configured.
- The repository must have a remote origin configured, that is, a hosted copy of the repository set up under the name origin.
- For creating pull requests, the GitHub CLI, the command-line tool `gh`, must be authenticated.

The Git and remote origin requirements are stated for the plugin in general, while the `gh` requirement is tied specifically to pull request creation.